An event-ticketing company is designing a back-office agent around Claude Fable 5.2 on Amazon Bedrock. The wish list has it operating a staff member's desktop, gaining refund abilities partway through a chat, and trimming its own history during long tool loops.

Each wish maps to something that Anthropic's docs don't list for Claude Fable 5.2 or Claude Mythos 5.2 on Bedrock:

- the SDK classes that connect browser use or computer use to your own browser or desktop
- mid-conversation tool changes
- the tool runner compaction helper

Fallback credit is missing from the listing for these two models on Bedrock too. None of the four should be counted on there. Bedrock serves both models only on `bedrock-runtime`, so general Bedrock support is no guide. The team can redesign around the gaps, for example by defining the refund tool from the first turn, or consider the first-party Claude API.